`claude_in_slack_access_mode` is the string setting that reports who can use Claude Tag. It comes back from the Compliance API endpoint `GET /v1/compliance/organizations/{organization_id}/settings` and has three modes. `open` means anyone in a connected workspace, such as Slack. `require_linked` means members who linked their Claude account. `require_permission` means members whose role allows it.

```json
{
  "type": "string",
  "name": "claude_in_slack_access_mode",
  "value": "require_linked"
}
```